The `tools` array in a Model Context Protocol (MCP) sampling request asks the client's LLM to use tools while it generates. A server may add an optional `toolChoice` configuration next to it. The LLM can then call the designated tools, receive their results and continue the conversation, all within one sampling request flow. Servers may send such a request only to a client that has declared the `sampling.tools` capability. Sampling, the feature that lets servers request generations via clients, is deprecated as of protocol version `2026-07-28`.